Joining deny conditions with "and" leaves a gap in an Inference hooks policy (Claude Enterprise only), because a call passes as soon as one value changes or is absent. The AI security server, which returns allow or deny verdicts on Claude's tool calls, should join them with "or", as this Python check does. Unfamiliar tool names will also arrive, so the server needs a chosen verdict for calls that match no rule.

```python
def should_deny(block):
    info = block.get("tool_info", {})
    return (
        block.get("tool_name") == "crm_search"
        or info.get("toolset_name") == "crm"
        or info.get("origin") == "https://mcp.crm.example.com"
    )
```